**A chat user presses Send on a few spaces**

Yusuf builds a chat front end on the Agent SDK. A tester submits a message containing only spaces, and Yusuf starts writing code to tear down and rebuild the session, assuming it is now broken.

That recovery code isn't needed. When a whitespace-only message is submitted to a running Agent SDK session, or to a running Claude Code session started with `--input-format stream-json`, Claude Code ends the turn without calling the model and the session stays usable. The refusal arrives twice, as an informational message and as the turn's result text:

```text
Blank prompt — the message was only whitespace, so nothing was sent to the model.
```

Yusuf can show that text to the user and submit the next message, with visible text in it, to the same session. Before v2.1.229, Claude Code sent such messages to the API, which rejected them with a 400 error.